**Limits of the protected files list in Claude Approvals**

The protected files list in Claude Approvals, which names files that control how pull requests are reviewed, is built in, and files outside it shouldn't be assumed protected. Examples that need a rule of their own if they matter to you are the `.github` folder, `CLAUDE.md`, `AGENTS.md`, `.mcp.json`, and the rest of the `.claude` folder beyond policy files and `.claude/classifiers/`. Write that rule in your policy file, `.claude/approvals.yml`.